An inventory of every named set of access that Claude can be given in Slack, showing ID and name, takes a few lines with the Python SDK. Claude Tag calls these sets Bundles. Additional pages load on their own during iteration, the most recently created Bundles print at the top, and each printed ID begins with `capp_`. The method that does this is `list()`, in the beta Claude Tag API for Claude Enterprise organizations only:

```python
client = anthropic.Anthropic()

bundles = client.beta.organization.claude_tag.bundles.list()

# Automatically fetches more pages as needed.
for bundle in bundles:
    print(f"{bundle.id}: {bundle.display_name}")
```